**Q: I'm new to open-source licenses. Am I right that I don't have to accept the GPL v3.0 just to receive and run a program like FFmpeg 7.0.2?**

That's right. The anthropics/skills repository's THIRD_PARTY_NOTICES.md lists FFmpeg 7.0.2 under the GNU General Public License v3.0, and section 9, "Acceptance Not Required for Having Copies", says no acceptance is needed to receive or run a copy of the Program. Ancillary propagation occurring solely as a consequence of using peer-to-peer transmission to receive a copy needs no acceptance either. Modifying or propagating a covered work (a work under the License) is different. Nothing other than the License permits those actions, and they infringe copyright if you do not accept it, so doing them indicates your acceptance.